David Loker, VP of AI at CodeRabbit, called what his company built with the Claude ecosystem "a team-wide planning system." In Anthropic's May 27, 2026 article he said, "The plan itself becomes a quality gate," and claimed that a really good plan upfront has a very pronounced downstream effect and yields much better code. The article added that in an AI-native coding workflow, many decisions that used to surface during code review are now made earlier, in the planning layer.